"Launch with a hackathon" is the second rollout step in Anthropic's article "How to scale agentic coding across your engineering organization." The article suggests uniting the organization in a kickoff event instead of a phased rollout where teams wait for access. Pilot users share the techniques and prompts they have developed while everyone experiments together. According to the article, the setting is low-stakes, skeptical engineers often change their perspective after hands-on experience, and creative applications surface that the pilot group may not have considered.